**`rate_limits` fields and the usage ring**

The `rate_limits` fields, added to a custom status line in Claude Code, let you watch how much of your plan's usage allowance remains. In the Claude Desktop app, clicking the usage ring serves the same purpose. Claude Code can also warn you when most of a usage window has been spent, before it runs out:

```text
You've used 85% of your session limit · resets 3:45pm
```